ICE Data Services, a plugin in the Claude marketplace for U.S. fixed income data, supports queries on municipal bond trades. The municipal trades that it covers are those reported to MSRB RTRS. Its listing names this coverage alongside a second set of trades, in corporate, agency and securitized products, which are reported to FINRA TRACE.